A dropped connection or a timeout does not immediately end a Claude API call made with the Anthropic PHP SDK. Out of the box, the library repeats the request as many as two more times, so the total can reach three attempts. It treats 5xx server errors, 429 Too Many Requests, 409 Conflict and 408 Request Timeout the same way. A developer who wants more or fewer repeats than two sets the `maxRetries` request option.